**Q: I suspect Claude 4.x picks up on small details in the sample outputs I paste into prompts, including ones I didn't intend. Is that plausible?**

Yes, and Anthropic flagged the issue. Its November 10, 2025 article "Best practices for prompt engineering for 2026" noted that Claude 4.x and similar advanced models pay very close attention to details in examples. The article drew two instructions from this for anyone using one-shot or few-shot prompting, meaning a prompt that contains one or several examples. First, make sure the examples align with the behaviors you want to encourage. Second, minimize any patterns in them that you want to avoid. A sample therefore deserves a check for unwanted details before it goes into the prompt.